**Which tools does the Goony plugin expose to Claude? Exact names, please.**

Goony, the weekly planner plugin in the Claude marketplace, lists 14 tools. In the alphabetical order of its listing, they are `add_fixed_events`, `add_tasks`, `complete`, `explain_block`, `find_items`, `get_changes`, `get_context`, `get_plan`, `list_tasks`, `manage_categories`, `move_block`, `pin_block`, `update_settings` and `update_task`. Three of the names begin with `get_` (`get_changes`, `get_context`, `get_plan`), three end in `_block` (`explain_block`, `move_block`, `pin_block`), two begin with `add_` and two begin with `update_`. The remaining four are `complete`, `find_items`, `list_tasks` and `manage_categories`.